**Two ID fields in a deletion reply**

While writing a logger for a cleanup job, a junior developer named Owen notices that the reply to each deletion carries the same identifier twice. He needs to decide which field to store and how to confirm that the call did what he asked.

Deleting a Code Artifact (a page, site or document made with Claude) through Anthropic's Compliance API returns an `ArtifactDeleteResponse` object with these fields:

- `type` is the constant string `"code_artifact_deleted"`, which confirms deletion.
- `code_artifact_id` is a string holding the ID of the Artifact that was deleted.
- `id` is a deprecated string that always has the same value as `code_artifact_id`.

Owen should check `type` for the confirmation and log `code_artifact_id`. Because `id` is deprecated in favor of `code_artifact_id` and never differs from it, ignoring `id` loses no information.